**What happens at the session limit, by runner version**

Hitting `--kill-session-after-min`, the backstop for runaway sessions, has different results depending on the version of the Claude Code self-hosted runner (public beta, Team and Enterprise plans). Runners older than v2.1.260 ended every session that hit it, allowing a running turn no more than the grace window to finish first. From v2.1.260 on, the session receives a grace window instead of being terminated on the spot. That window lasts 15 minutes unless you adjust it with `SELF_HOSTED_RUNNER_MAX_LIFETIME_GRACE_MS`.